Claude Opus 5 can produce long user-facing responses by default, even though Claude's latest models are generally more concise than previous ones. Turning down the effort setting does not reliably make those responses shorter. The recommended fix is in the prompt: ask explicitly for conciseness. The Claude Opus 5 prompting guide offers a sample instruction under its heading on response length and verbosity.